**Decision guide: whether, what and where to publish with `/kb-article`**

Support teams using the customer-support plugin from Anthropic's anthropics/knowledge-work-plugins repository face several choices before a knowledge base article exists. The plugin's `/kb-article` skill addresses each one.

**Is this a case for the skill?** Yes, if any of these holds:
- A ticket resolution is worth documenting for self-service.
- The same question keeps coming up.
- A workaround needs to be published.
- A known issue should be communicated to customers.

**Which kind of article?** The skill's first step has Claude identify the problem (the original issue, question or error), the solution (the resolution, workaround or answer), who is affected by user type, plan level or configuration, and whether the matter is one-off or recurring. Claude also picks the best fit among five types: how-to, troubleshooting, FAQ, known issue or reference.

**Update or create?** If the input includes a ticket reference, Claude is told to check the connected knowledge base for a similar existing article, which bears on updating versus writing a new one. The same lookup pulls the ticket thread, resolution and internal notes from the support platform and searches the project tracker for a related bug or feature request.

**What should the title contain?** Whatever the customer would look for. When a tool is involved, name it: "How to configure SSO with Okta", not "SSO Setup". For a visible symptom, "Fix: Dashboard shows blank page" beats "Dashboard Issue". Specific search terms make "API rate limits and quotas" better than "API Information". Where an error appears, quote it exactly: "Error: 'Connection refused' when importing data" is preferred to "Import Problems".